# How to give each Claude Code teammate its own pane

These steps apply to agent teams, the experimental Claude Code feature in which a lead session coordinates teammate sessions. Enable it first with `CLAUDE_CODE_EXPERIMENTAL_AGENT_TEAMS=1`.

**1. Prepare the terminal you'll run Claude Code in.** Split panes need one of two setups:

- tmux, installed with your system's package manager. On Windows, run both Claude Code and tmux inside WSL.
- iTerm2 with the `it2` CLI installed and the Python API switched on under **iTerm2 > Settings > General > Magic > Enable Python API**.

`tmux` has known limitations on certain operating systems and has traditionally worked best on macOS. The suggested way into it is `tmux -CC` in iTerm2.

**2. Change the display mode.** Teammates run in-process, inside your main terminal, until `teammateMode` says otherwise. Edit `~/.claude/settings.json`:

```json
{
  "teammateMode": "auto"
}
```

This value adapts to the terminal: split panes inside tmux or iTerm2, in-process everywhere else.

To try the mode for one session without editing the file, pass a flag instead:

```bash
claude --teammate-mode auto
```

`--teammate-mode` is experimental, and `claude --help` doesn't list it, so its absence from the help output is expected.

**3. Launch and spawn.** Run `claude` inside tmux or in iTerm2, then ask Claude to spawn teammates. If iTerm2 shows a setup prompt for `it2`, choose **Install it2 now**, which opens the panes in your iTerm2 window.